**`--load-step-duration` (MCP Inspector CLI)**

`--load-step-duration` sets how many seconds each stage lasts in an MCP Inspector load run that uses `--load-steps` or `--load-ramp`. Its default is `10`. Because the stages are bounded by this value, a stepped or ramped run refuses `--load-duration` and `--load-requests`. The Inspector opens its connections to the server once, and those same connections serve all of the stages.

```bash
mcp-inspector --cli <server> --method tools/call --tool-name search \
  --tool-arg query=mcp --load --load-steps 10,25,50,100 --load-step-duration 30
```